**Q: Claude on Amazon Bedrock: who manages it, and what's the point of it?**

AWS manages it. Claude on Amazon Bedrock is a Claude API option in which Claude models are fully managed by AWS. Anthropic names two things customers can build with on it: unified governance and international data locality. Unified governance means customers apply their policies, logging, and access controls. International data locality is supported because inputs, outputs, and inference run inside the AWS security boundary the customer controls. Anthropic's "Claude on AWS" page lists it next to a second API option, Claude Platform on AWS, which gives access to the full Claude Platform with AWS-native authentication and billing.